The file named by `ANTHROPIC_IDENTITY_TOKEN_FILE` holds the JWT that the Anthropic SDKs and the `ant` CLI exchange for access under workload identity federation, for example when CI calls the Admin API. Its contents may be good for one exchange only: by default, a JWT with a `jti` claim is accepted a single time, and GitHub Actions tokens include that claim. The workload therefore overwrites the file with a newly issued JWT before it starts each new process and before each refresh.

```bash
export ANTHROPIC_IDENTITY_TOKEN_FILE=/path/to/jwt
```